Where a computer use agent is deployed decides whether its tool declaration survives an upgrade from Claude Fable 5.1. On Amazon Bedrock, the earlier `computer_20251124` tool doesn't produce an error with Claude Fable 5.2. Anywhere else, such as the Claude API or Microsoft Foundry, Claude Fable 5.2 answers that tool with a 400 error. Claude Platform on AWS is a separate platform from Bedrock, so the error applies there too. The fix on the affected platforms is to declare `computer_toolset_20260801` instead.